**We give each customer their own workspace on Claude Platform on AWS. How do I confine a role to just one of them?**

Use a two-statement IAM policy. The first statement allows all actions on that workspace's ARN, and the second lets the role authenticate with an API key:

```json
{
  "Version": "2012-10-17",
  "Statement": [
    {
      "Effect": "Allow",
      "Action": "aws-external-anthropic:*",
      "Resource": "arn:aws:aws-external-anthropic:us-west-2:123456789012:workspace/wrkspc_01AbCdEf23GhIj"
    },
    {
      "Effect": "Allow",
      "Action": "aws-external-anthropic:CallWithBearerToken",
      "Resource": "*"
    }
  ]
}
```

A SigV4-only role can skip the second statement. Neither statement grants `AssumeConsole`, the action for opening the Claude Console. It doesn't bind to a workspace ARN, so the wildcard misses it, and a role limited to one workspace should not have it.